Each person who connects a work or school account to Claude is bound to their own organization's Microsoft Entra tenant by a digitally signed access token. That signature is what enforces the separation between one tenant and another cryptographically. Claude's Microsoft 365 connector does this within a common-scoped multi-tenant configuration, and the property is called multi-tenant isolation.